A scrum master has two chores after a planning meeting. The next sprint needs a record in the team's TestDino project, and the current one has slipped, so its dates are wrong. He asks Claude to take care of both.

The testdino-releases skill, which ships in the TestDino plugin in anthropics/claude-plugins-community, tells Claude to use `create_release` or `update_release` for release changes. This is the fourth step in the skill's preferred flow. The new sprint is a new release, so it calls for `create_release`, while the slipped dates belong to an existing release and call for `update_release`. The skill assigns its other two tools, `list_releases` and `get_release`, to finding releases and reading their details. If the `projectId` is not yet known, Claude calls `health` first.